**Cargo credential files in srt on Windows**

Cargo's `credentials` and `credentials.toml` stay unreadable in the Anthropic Sandbox Runtime's Windows alpha, even when `CARGO_HOME` points at the user's directory. The deny is placed on the files themselves, whatever names the directory, so any operation needing a registry token fails inside the sandbox. Cargo's `config.toml` in the same directory remains readable, like `.npmrc`, which means a registry token written there rather than in `credentials.toml` can be read by sandboxed commands.